**Mildly annoyed question: why does context editing need an extra header at all? Isn't a request field enough?**

The header is there because the feature isn't part of the standard API yet. On Claude Platform, beta headers are how developers access experimental features and new model capabilities before those become standard. Context editing, which clears old tool results or thinking blocks from conversation history on the server, is in beta on every model, so it falls into that category. The header and the field do separate jobs on a `/v1/messages` request: the beta header `context-management-2025-06-27` gives you access to the feature, and the `context_management` field is what invokes it. Copy the header value exactly, date included.